**Why a transform hit the envelope instead of each list item**

A list command in the Claude API's `ant` CLI normally fetches pages automatically and runs the `--transform` GJSON expression on every item. If the output is instead the response body's raw JSON bytes, with no auto-pagination and the expression applied to the pagination envelope, the setting responsible is `--format raw`. A developer who only wanted strings without their JSON quotes, as `jq -r` gives, picked the wrong option. The flag for that is `--raw-output`.